Halving a picture until Claude accepts it is how an astronomy club's star-chart app handles refusals. It works, but it throws away more detail than necessary.

The app sets `"transformations": {"oversized_image": "error"}` on its image blocks, so the Claude Messages API rejects images that it would otherwise shrink. The rejection already contains the right size. For a 1920×1080 embedded image and a standard-tier model, it reads:

```text
messages.0.content.0: image dimensions 1920x1080 exceed the maximum image size of a model named on this request and would be downsized to 1456x819; scale the image to at most 1456x819 or set the image's oversized_image setting to "downsize"
```

The message gives two remedies: scale to at most the stated size, or switch the setting to `"downsize"`. That size keeps the aspect ratio and is the largest that every model named on the request accepts, so rescale to it and resend.